**Q: After the IP clause review in claude-for-legal goes through each clause, does it look at whether they fit together?**

Yes. The `/ip-clause-review` skill, part of the ip-legal plugin in Anthropic's claude-for-legal GitHub repository, has a cross-clause consistency step (Step 4). Its premise is that "IP clauses fail as a system." The step asks five questions:

1. Does the license grant match the scope of what is being licensed?
2. Do the warranties cover everything the grant covers?
3. Does the indemnity cover what the warranty promises?
4. Does termination pull the license back?
5. Is the IP allocation consistent with any related statement of work (SOW), order form or side letter?

Anything flagged goes into the memo's cross-clause consistency part for attorney review.